Self-contained design is the rule for in-chat widgets built with `@modelcontextprotocol/ext-apps`, because almost nothing external is allowed inside them. Anthropic's `build-mcp-app` skill, part of the `mcp-server-dev` plugin, traces this limit to how the host runs an MCP app widget. Its iframe is not under a single restriction but under both a restrictive Content-Security-Policy and the HTML `sandbox` attribute.